**Values of `allowed_callers` (Claude API tool definitions)**

The `allowed_callers` field says where a tool can be called from. It belongs to programmatic tool calling, in which Claude's code calls tools inside a code execution container (tool version `code_execution_20260120` or later). On supported models such as `claude-opus-5-6`, the values work as follows:

- `["direct"]` guides Claude to call the tool directly. This is the default when the field is omitted.
- `["code_execution_20260120"]` guides Claude to call the tool only from within code execution.
- `["direct", "code_execution_20260120"]` lets Claude call the tool either way.

```json
"allowed_callers": ["code_execution_20260120"]
```